A submitted DMCA counter-notice opens a watch window of 10–14 business days, and a counter-notice puts content back up unless the original sender sues within it. Tracking that period means calendaring the window's end date, watching for a suit filing in the claimant's district, and planning for both outcomes, content restored or suit filed. Anthropic's claude-for-legal repository has Claude put these items, along with the service provider, submission date and confirmation ID, into one file after submission. The instruction belongs to the ip-legal plugin's takedown skill, and the file is `<matter-folder>/takedown/<slug>/counter-submission.md`.